# Choosing a git setup for a Claude Code self-hosted runner

In a Claude Code self-hosted environment (public beta on Team and Enterprise plans), the runner you deploy takes care of repository checkouts, but out of the box it sets up no git identity and no credentials. The image and the process environment are yours, so the git configuration is your decision.

**Should commits look like those from Anthropic-hosted sessions?** If so, start the runner with `--configure-git`. It writes the same identity and commit-signing configuration that those sessions use. Push credentials are not part of it, and you still supply them in the image.

**Do you want your own identity on commits?** Ship git config in the image and set identity and push credentials yourself. A team that commits under its own bot identity takes this route.

**Are the repositories on github.com?** Then Anthropic can also serve git for the runner's sessions. Ask for this Anthropic-managed git with `--use-anthropic-git-proxy` or by setting `CLAUDE_RUNNER_USE_GIT_PROXY=1`.

**Which Git version does the runner host have?**

| What you use | Minimum Git |
| :- | :- |
| SSH commit signing from `--configure-git` | 2.34 |
| `--use-anthropic-git-proxy` | 2.32 |
| Resuming sessions from branches pushed by `--push-outcome-on-release` | 2.29 |
| None of these, with identity managed by you | 2.24 |

A runner behind a self-hosted Agent Proxy should be checked against the git version in the Agent Proxy's runner requirements.

**Is the runner behind a self-hosted Agent Proxy?** In that case the machine's own git sign-in does not accompany the HTTPS clone, which passes through the Agent Proxy. Save the credential in a Claude Tag bundle. The exceptions are a runner that uses Anthropic-managed git and a runner that clones with a `checkout` hook.